# Troubleshooting document uploads in Claude

**"Uploaded file is too large" appears for a PDF.**
Check the page count. Claude doesn't accept PDFs longer than 1000 pages, and attempting to upload one produces this error. Divide the document into smaller sections so that each stays within the limits, and upload those.

**An XLSX spreadsheet won't upload.**
XLSX is the one supported document type with a prerequisite: code execution and file creation must be enabled in your account. Enable it, then upload the file again.

**You aren't sure that the document type is supported.**
Compare it with the list of document types that Claude works with: PDF, DOCX, CSV, TXT, HTML, ODT, RTF, EPUB, JSON and XLSX.

**The PDF uploaded, but Claude can't describe its charts.**
Length is the likely cause. In a PDF of 100 pages or fewer, Claude analyzes visual elements such as images, charts and graphics along with the text. From 101 to 1000 pages it processes the text only. A 150-page report therefore uploads normally while its figures go unanalyzed. Upload the pages that hold the figures as a separate PDF of no more than 100 pages.

**Claude doesn't see a picture inside a DOCX, EPUB or other non-PDF document.**
This is expected at any length. For documents that aren't PDFs, Claude extracts text and nothing else, so it can't read or interpret images embedded in them. A diagram placed inside a two-page DOCX file is unreadable to Claude even though the surrounding paragraphs come through.